**Which formats a Zoom Video SDK app receives**

An application that handles both video and share content from the Zoom Video SDK deals with a single picture format, since each arrives in YUV420. For video that means the I420 layout, in which Y, U and V sit in separate planes. Sound is different: it is delivered as raw samples in PCM 16-bit form. All of this media reaches the app without compression or processing, and the Zoom plugin's Linux Video SDK guide in Anthropic's knowledge-work-plugins repository groups it under the name raw data.